**Q: Brand new to MCP Apps. What needs to exist before I add the "only the newest widget stays active" logic?**

That logic, known as instance supersession, builds on a working MCP App for Claude and assumes three things are already done. You have registered a UI resource, you have registered a tool, and your widget has created an `App` instance from the `@modelcontextprotocol/ext-apps` package. In TypeScript the last step looks like this:

```ts
import { App } from "@modelcontextprotocol/ext-apps";

const app = new App({ name: "cart-demo", version: "1.0.0" });
```

If any of these pieces is missing, work through the SDK Quickstart at https://modelcontextprotocol.github.io/ext-apps/api/documents/Quickstart.html first, then add the server-side key and the widget-side election.